"Trust and resume" is the button a user clicks to continue an imported chat in Claude Desktop on 3P, the desktop app configured with a third-party inference provider. The app asks for this confirmation when the user sends the first message in a chat imported from claude.ai. After the click, the reply comes from the provider the organization configured, not from claude.ai.